**Q: New to this, so bear with me. My Ruby chat app shares one Anthropic client across many conversations. How can I label a traced Claude call with the conversation it belongs to?**

Attach an OpenTelemetry conversation ID to the individual request. In the Anthropic Ruby SDK, it goes in `request_options`, under `open_telemetry`, as `conversation_id`:

```ruby
message = client.messages.create(
  model: "claude-opus-5-6",
  max_tokens: 1024,
  messages: [{role: "user", content: "Hello, Claude"}],
  request_options: {open_telemetry: {conversation_id: "conv_42"}}
)
```

Since the ID travels with the call, your shared client can send `"conv_42"` on one request and a different value on the next. Note the two places the name `open_telemetry` appears: as an option of `Anthropic::Client.new` for client configuration, and inside `request_options` for this per-request value.